**`tasks/result` in MCP SEP-1686**

`tasks/result` retrieves the result of a completed task in SEP-1686 (Tasks), a Model Context Protocol proposal created 2025-10-20. The request, in TypeScript notation:

```typescript
{
  taskId: string; // The task identifier to retrieve results for
}
```

The response has the structure that the original request would have returned if executed without task augmentation. A `tools/call` task, for example, returns a `CallToolResult` structure. Calling the method for a task in any status other than `completed` produces an error. SEP-1686 is a historical record of the experimental tasks feature in the `2025-11-25` specification.